**A lagging manifest doesn't change a tag-resolved constraint check**

A maintainer might tag a plugin release while the manifest at that commit still carries an older version number. In Claude Code, other plugins' version constraints on that release are evaluated without the stale number. For example, a plugin that requires `~2.1.0` is satisfied by a dependency resolved from the tag `secrets-vault--v2.1.0`, whatever older value the manifest holds. For dependencies resolved from git tags, the tag's version takes precedence over the `version` field in `plugin.json`.